**Q: I believe only one Launch Radar worker can write files, and that it stamps a privilege header on the memo. Have I got that right, and is there anything to check first?**

Both points are right. In the Launch Radar template from anthropics/claude-for-legal, `memo-writer` is the only worker with Write access. It has the tools `Read`, `Write` and `Edit`, it has no connectors, and it produces `./out/launch-radar-<date>.md`. It also prepends the work-product privilege header, which it takes from the plugin config. The thing to check is the header's wording: the README says to confirm the exact marking with your GC (general counsel) before deploying, because per-jurisdiction variations apply.